The `traces` key of the `open_telemetry` option is where `content_mode` lives in the Anthropic Python SDK; `content_mode` does not go at the top level of the option. `tracer_provider`, by contrast, is a top-level key that sits beside `traces`. One client can take both, tracing through a specific OpenTelemetry tracer provider and recording content:

```python
from anthropic import Anthropic

# provider is an OpenTelemetry TracerProvider
client = Anthropic(
    open_telemetry={"tracer_provider": provider, "traces": {"content_mode": "content"}}
)
```